**The replica count in Claude apps gateway pool sizing**

The replica count used to size the Claude apps gateway's Postgres connection pool is the most replicas that run at once. Start from the autoscaling maximum, or from the fixed replica count if the deployment doesn't autoscale. Then add the extra replicas that a rolling update starts before it stops old ones. On Amazon ECS with default settings, and on Cloud Run, those extras can be as many again. Multiply the result by `store.max_connections`.